**Q: Were there any speed gains with real numbers in Claude Code 2.1.326? I'm on Windows, use Claude Desktop too, and sometimes run a lot of subagents.**

Several. On Windows, a session's first Bash command runs about a second faster. In new Claude Desktop sessions, the first turn no longer waits up to 500 ms for local MCP servers whose tools load on demand, so the first response arrives sooner. When more than 20 subagents are running, CPU use drops because token counts for background agents whose transcript isn't open update every 5 seconds. The release also improved response time after reading or editing files, most noticeably on Windows.